A regional bakery chain runs an order-summary script that calls the Claude API. The contractor who set it up moved on a year ago, yet the script's key still authenticates every night, and nobody on staff can say whose key it is.

That is how a legacy workspace key behaves on Claude Platform. A workspace key is a Developer API key created with **Linked account** set to **Not linked**. It acts as no one, so it keeps working after the people who set it up have left, and it stops when its workspace is archived.

Replacing it gives the bakery better security and observability. Personal keys and service account keys are tied to an identity and don't outlive their owners. For an unattended nightly job that has to use a key, a service account key fits, because it doesn't stop working when one person leaves.